**`args` is being ignored in my launch.json**

My Claude Desktop preview entry in `.claude/launch.json` has `"runtimeExecutable": "npm"` and `"args": ["run", "dev"]`. Aren't `args` and `runtimeArgs` interchangeable?

**Answer:** They aren't; each belongs to a different field. `runtimeExecutable` (a string) is the command to run, such as `npm`, `yarn`, or `node`, and its arguments go in `runtimeArgs` (a string array). `program` (a string) names a script to run with `node`, and `args` (a string array) is passed to that script. `args` is used only when `program` is set, which explains what you saw. Rename the field:

```json
{
  "name": "my-app",
  "runtimeExecutable": "npm",
  "runtimeArgs": ["run", "dev"],
  "port": 3000
}
```

Save `args` for entries such as `"program": "server.js"`.